**Q: I'm logging message origins in my TypeScript Agent SDK app and keep seeing `channel`, `coordinator` and `auto-continuation`. I get `human`, but what are these three telling me?**

A: They're values of `kind` in `SDKMessageOrigin`, the type that records where a user-role message came from. `channel` marks a message arriving on a channel, and its `server` field names the source MCP server, as in `{ kind: "channel"; server: string }`. `coordinator` marks a message from a team coordinator in an agent team. `auto-continuation` marks a synthetic turn injected when the session continues without fresh user input, such as a command result that triggers a follow-up prompt. Leave all three to Claude Code and Anthropic servers rather than setting them from your application.